The surrogate-spawn class of escape covers ways for a sandboxed process to get another process started out-of-band: Task Scheduler, `PROC_THREAD_ATTRIBUTE_PARENT_PROCESS` onto a broker-owned process, BITS, and out-of-process COM with `RunAs="Interactive User"`. According to the README of Anthropic Sandbox Runtime (srt), running under a distinct user SID (security identifier) on Windows structurally closes this class. Whatever gets spawned still carries the `srt-sandbox` SID, so its own connections stay under the Windows Filtering Platform egress fence and it has no rights on the calling user's files. Traffic a system service carries for it is a separate matter, listed as a known limitation.